**`getTemplateLogs` in the email-agent demo always gives me an empty array. Is logging broken?**

The empty array says nothing about logging. In the Actions Specification (v2) of the email-agent demo (anthropics/claude-agent-sdk-demos), `ActionsManager.getTemplateLogs()` is only a TypeScript stub:

```typescript
async getTemplateLogs(templateId: string, limit: number = 50): Promise<ActionLogEntry[]> {
  return [];
}
```

It returns `[]` whichever template ID you pass and whatever `limit` you set (the default is 50). Execution records are written separately, as JSONL files with one JSON object per line, in `agent/custom_scripts/.logs/actions`. To make the method useful you have to implement it: read those files and filter the entries by `templateId`, similar to `ListenersManager.getListenerLogs()`.